Hundreds of bugs in open source software had gone through decades of human review without being caught before an AI model found them, according to Anthropic. Vulnerabilities found by that same model were fixed in code Mozilla shipped in March 2026. Anthropic identifies the model in both cases as Claude Opus 4.6, and reports the results on its cybersecurity solutions page.